# Decision Guide: Folder, Skill or Memory for Claude?

Global instructions, the standing instructions you write for Claude, are included in every chat. Claude offers three more flexible ways to supply standing instructions: a folder with files it can reference, a skill, and its memory. The questions below point to the one that fits.

**Is the information relevant to some of your conversations but not all of them?**
Choose a folder with files. Claude can keep such context organized in folders and pull it in only when it is relevant, so a folder is the approach for anything Claude should access selectively. The folder can take one of three forms:

- a Claude project
- a connected third-party cloud drive
- a folder on your own computer

**Do you have instructions for one particular kind of job?**
Choose a skill. A skill is a set of standing instructions that you trigger when it would help. Claude loads the instructions at the point the skill is triggered.

**Do you want Claude to note important things as you share them?**
Choose memory. It works only when turned on. Claude then writes the notes itself and carries them in its context in every chat, so memory is not a selective tool.

As an illustration, a researcher might keep background on three separate experiments in a folder, put the instructions for formatting a methods write-up in a skill, and turn on memory so that Claude takes notes on important points mentioned along the way.